A developer tuning a recipe assistant built on Claude has run several rounds of prompt changes against a fixed test set. The status table gives her numbers, but she wants to look through the results visually and keeps pasting scores into a spreadsheet after each round.

The claude-api skill's eval hill-climbing workflow, started with `/claude-api hillclimb`, already covers this. Hill-climbing means running the eval, reading failures, changing something, and running again. Each round, alongside the status table, the workflow regenerates an HTML report by running a report builder on the flow directory, `.claude/hillclimb/<flow>/`, where that flow's round results are kept. Because the report is rebuilt every round, once the round's eval runner has exited, she can open it and drill into the results without maintaining her own spreadsheet.